Which model should power a restaurant group's agents? One reformats the daily specials for each location. Another must carry a sprawling rewrite of the group's old point-of-sale codebase through many dependent stages, the toughest job that the team has.

In Claude Managed Agents, the model is part of the agent config, the reusable, versioned definition that also holds tools, skills and the system prompt. The default choice is `claude-opus-5-6`, so the daily-specials agent uses it with no further deliberation.

The exception is the hardest long-horizon work, for which `claude-fable-5-2` (Claude Fable 5.2) is chosen instead. The point-of-sale rewrite fits that description, so its agent config names `claude-fable-5-2`. Any further agent that the group adds starts from `claude-opus-5-6` unless its job also belongs among the hardest long-horizon tasks.